**A mentoring conversation: "I want the tool call to be dependable" (Claude Opus 5, Python SDK)**

*Junior:* My stock lookup tool is described as "Gets the stock price for a ticker." What should I fix first?

*Senior:* That sentence, and the `ticker` parameter, which has no description. Both leave Claude many open questions. Cover what the tool does, when it applies, what data it returns and what `ticker` means: for instance, that it returns the latest trade price in USD and nothing else about the company.

*Junior:* I also added sample inputs in `input_examples`. The API will tell me if one is wrong, won't it?

*Senior:* Usually, with a 400 error. Sometimes it skips the check, for example when the schema has a `pattern`, and then Claude sees the invalid example. Validate each one against `input_schema` on your side.

*Junior:* How do I require a call to one particular tool?

*Senior:* Name it in `tool_choice`. Here is the weather tool from our other service, with its definition in the `tools` list:

```python
response = client.messages.create(
    model="claude-opus-5",
    max_tokens=1024,
    tools=tools,
    tool_choice={"type": "tool", "name": "get_weather"},
    messages=[{"role": "user", "content": "How warm is it in Austin?"}],
)
```

Claude Opus 5 accepts that, as long as manual extended thinking is off. Claude Opus 5.5 and 5.6, Sonnet 5.5 and 5.6, Fable 5.1 and 5.2, and Mythos 5.1 and 5.2 return a 400 error.

*Junior:* And if I need a guaranteed call whose inputs match my schema?

*Senior:* Use `tool_choice={"type": "any"}` with strict tool use, which means `strict: true` on your tool definitions. On a model that accepts forcing, that combination guarantees both.